A secret that you create and then include with every request is what Claude Platform calls an API key. Someone searching the Claude Console for the longer term "Developer API key", meaning the kind that works with APIs calling Claude, will find those keys under a shorter name. The Console says "API key" and lists them on its **API keys** page.